# Case files: the header was right and the picture was gone

Each case below involves `claude-opus-5-6`, the Claude API and the MCP connector, the beta feature that lets the Messages API call remote Model Context Protocol servers. Every first request sent `mcp-client-2026-11-21`, the header that enables images from MCP tools.

**Case 1: a new setting.** A chart tool worked until the team turned on tool result clearing. A request with that feature on can have MCP images left out.

**Case 2: a change of model mid-request.** A fallback model took over, and the tool returned its image after that point. This timing can cause an omission.

**Case 3: a new neighbor.** The request gained a tool that the API recognizes as a finance service. A tool or MCP server recognized as a health or finance service can lead to images being left out.

**Case 4: identical code, another workspace.** That workspace used customer-managed encryption keys. An organization or workspace with those keys, Access Transparency or zero data retention can lose MCP images.

**Case 5: the opposite failure.** An image did arrive, and the next turn switched to `mcp-client-2026-09-15`. The API answered with a 400 error, as it does for any other `mcp-client` header once an `mcp_tool_result` block holds an image. The fix was to keep the original header and return the assistant message unchanged, remembering that those images count toward the request's image limits.

**What cases 1 to 4 share.** All come from a non-exhaustive list of situations where images *can* be omitted, which is separate from four situations where they always are. The header is no guarantee of delivery, so code should check a block's `type` before treating it as an image.